A head of research at a systematic fund is deciding which of her teams should be first to try an AI coding tool. She wants a group whose daily work gives the tool something concrete to do and a clear way to tell whether the output holds up.

Anthropic's guide "The AI Investment Firm" points her toward quantitative research, which it calls a natural fit for Claude Code. The guide gives three reasons. Most of a quant researcher's work already consists of writing and running code. The data those researchers handle is structured. And the feedback loop is a backtest, a run of the idea against historical data, so each piece of work meets a test. Her quant desk matches all three conditions the guide names, which makes it the team she can justify starting with.